On an oldest-first request, `transcript_page_read_limit_exceeded` ends the attempt for that session. This Claude Compliance API 400 code means that a page of a local session transcript (a session run on a user's machine) is too large to read, and the request should not be retried. Hold on to the pages read so far, record the session as incomplete, continue with the rest of the export, and contact your Anthropic representative with the `request-id` response header.